Darnell runs the software for a regional theater's box office. His memory cleanup job reports that it is done, and he is scanning the response for the reorganized content, unsure where to look.

The job is a dream in the Claude API's beta Dreams feature, an asynchronous job that uses past sessions to produce a reorganized version of a memory store. The result lives in a memory store, and the dream's `outputs` tell him which one. An entry in `outputs`, typed as `BetaDreamOutput`, references the memory store holding the result. `BetaDreamMemoryStoreOutput` is the object describing that memory store as an entry in `outputs`.

Darnell fetches the dream and reads its `outputs` to find the output memory store:

```
GET /v1/dreams/{dream_id}
```